**There's a `whsec_...` value in the config I inherited for our self-hosted Managed Agents setup, but no code seems to read it. Dead setting?**

Probably not. A value in that format is the webhook signing key, which belongs in the `ANTHROPIC_WEBHOOK_SIGNING_KEY` environment variable. Its purpose is webhook signature verification for setups that use webhook-driven wake, meaning that a webhook triggers your worker.

You may find no explicit reference because the Anthropic SDK reads that environment variable automatically for `client.beta.webhooks.unwrap()`. Search the codebase for that call. If it's there, the key is in use.

A deployment without webhook-driven wake doesn't need this credential. It's also distinct from `ANTHROPIC_ENVIRONMENT_KEY` (`sk-ant-oat01-...`), which gives access to the environment's work queue.